# Troubleshooting: `Plugin "<name>" not cached at <path>` in Claude Code

**Where it appears:** the **Errors** tab of the panel that `/plugin` opens inside a Claude Code session.

**What it means:** Claude Code looked for the plugin and found no usable copy. Clearing the plugin cache is one way to get into this state. Before v2.1.323, the same line could also appear for a plugin that you had never installed and that only a repository's settings enabled.

**Fix:** install the plugin from your shell. The form of the command depends on what enables the plugin.

*Case 1: the repository enables it.* You opened a repository whose `.claude/settings.json` turns the plugin on. Take the plugin's key from `enabledPlugins` in that file, change to the project folder, and install at project scope:

```shell
claude plugin install <name>@<marketplace> --scope project
```

Here `<marketplace>` is the catalog that Claude Code installs the plugin from.

*Case 2: anything else.* Leave the scope flag off:

```shell
claude plugin install <name>@<marketplace>
```

This command re-downloads a plugin whose install directory has gone missing, even though Claude Code still holds a record of the install.

**Finish in the session:** in both cases, go back to the Claude Code prompt and reload:

```text
/reload-plugins
```

**How to confirm:** open `/plugin` again. The entry is gone from the **Errors** tab, and the plugin is listed under **Installed**.